A system service account, in Anthropic Deputy CISO Jason Clinton's CISO guide to agentic AI, is a self-contained, single-purpose, least-privilege identity that does exactly one thing for the business, with no human identity attached. It marks one end of the agentic identity spectrum, opposite the human credential. Clinton's examples are an incident-response agent, a ticket triage agent, an autonomous code reviewer and Claude Tag, Anthropic's shared workspace agent.